For marketing work, a small business owner using Claude has eight skills: social-content-engine, seo-ai-visibility, review-reputation, marketing-monday, growth-pulse, content-strategy, canva-creator and ad-manager. Another eight deal with sales and leads: lead-finder, lead-triage, speed-to-lead, call-list, outreach-composer, reactivate, grow-pipeline and crm-autopilot. These sixteen skills form the Marketing group and the Sales & leads group of Anthropic's Small Business plugin.